A debugging command in an interior-design studio's app prints one line per item attached to a client's agent conversation. It assumes that every item has an identifier, and one kind does not.

The items are session resources in Claude Managed Agents, and entries of type `memory_store` have no `id`. A loop written with the Claude PHP SDK (`beta` namespace) should test the type first and move on:

```php
$listed = $client->beta->sessions->resources->list($session->id);
foreach ($listed->data as $entry) {
    if ($entry->type === 'memory_store') continue;
    echo "{$entry->id} {$entry->type}\n";
}
```

`list()` takes the session ID, and the entries are found in the result's `->data`. Because the `continue` comes ahead of the `echo`, `$entry->id` is read only for entries that are not memory stores.